Anthropic's Zero Trust for AI agents guide describes AI agents as executing operations without human initiation or approval at each step. Its example is an agent researching a topic, which might search the web, synthesize the information it finds and produce a report with no human review. The guide points out the other side of this efficiency: "a manipulated agent can cause harm at machine speed."